# How an Agent Skill spends context

An Agent Skill is a set of instructions for Claude built around a file called `SKILL.md`, which may be accompanied by additional files. A good Skill has three qualities: it is concise, it is well structured, and it has been tested with real usage. Together these let Claude discover the Skill and apply it effectively.

The reason for concision lies in the context window. A Skill never has that window to itself. The same space holds the system prompt, the conversation history, the metadata of other Skills, and the request the user actually made. Authors are therefore asked to treat the context window as a public good.

Loading happens in stages, so not every token in a Skill costs something immediately:

1. At startup, only the metadata of all Skills is pre-loaded. Metadata means the name and the description.
2. Claude reads a Skill's `SKILL.md` only when that Skill becomes relevant.
3. Additional files are read only as they are needed.

The first stage draws on the YAML frontmatter of `SKILL.md`, where two fields are required: `name` and `description`.

Staged loading can suggest that the length of `SKILL.md` is unimportant, but that conclusion is mistaken. The cost is delayed rather than removed. From the moment Claude loads the file, each of its tokens competes with the conversation history and the other context, so a padded `SKILL.md` takes space that the rest of the task could have used.